**Q: Someone told me Praxis AI cuts every professor's workload by 70%. Accurate?**

The claim is narrower than that. Praxis CEO David James Clarke IV said in Anthropic's case study, "We've seen up to 70% time savings for faculty," so 70% is the upper figure that Praxis had observed and not a result for every professor. Clarke traced the savings to repetitive queries. Praxis's Claude-powered digital twins, which act as virtual teaching assistants, handle those questions, and he said this frees professors to focus on high-value interactions with students.